**I'm curious why a trading firm like IG Group wanted an AI assistant in the first place. What problem was it trying to fix?**

IG Group works in a highly regulated financial environment spread across multiple international markets, and that creates several pressures at once. Its teams have to produce high-quality content in different languages, handle complex regulatory requirements and react quickly when markets change. According to Anthropic's case study, IG Group adopted Claude for Work because it wanted an AI solution with four qualities: an understanding of financial context, better collaboration between teams, faster content production and less reliance on external agencies.